# Test plan: one model for checking `budget_tokens` requests on every platform

**Goal.** Our library builds Messages API requests for the Claude API and several clouds. Some callers still use extended thinking, the deprecated option that gives an earlier Claude model a reasoning budget, so that code path needs coverage until they migrate to adaptive thinking.

**Baseline model.** We chose Claude Haiku 4.5. No other model is listed for extended thinking on all of the Claude API, both Amazon Bedrock offerings, Claude Platform on AWS, Google Cloud and Microsoft Foundry, and its status is available on each. The Claude API case, written with the Python SDK:

```python
import anthropic

client = anthropic.Anthropic()

response = client.messages.create(
    model="claude-haiku-4-5",
    max_tokens=4096,
    thinking={"type": "enabled", "budget_tokens": 1024},
    messages=[{"role": "user", "content": "Is 391 prime?"}],
)

assert any(block.type == "thinking" for block in response.content)
```

The budget of 1,024 is the minimum allowed and sits below `max_tokens`, as required.

**Baseline-only targets.** Microsoft Foundry hosted on Azure and the Amazon Bedrock offering other than bedrock-runtime get no further cases. Claude Haiku 4.5 is all they list, with Claude Opus 4.5, Claude Opus 4.6, Claude Sonnet 4.6 and Claude Mythos Preview absent.

**Google Cloud.** A single case list serves the Anthropic managed and Google managed offerings, because their support matches. It adds Claude Opus 4.5 (available) and Claude Opus 4.6 and Claude Sonnet 4.6 (both deprecated).

**Widest target.** The Claude API needs five models. Four are those of Claude Platform on AWS: Claude Opus 4.5 and Claude Haiku 4.5 available, Claude Opus 4.6 and Claude Sonnet 4.6 deprecated. The fifth is Claude Mythos Preview, which is available.

**Negative case.** Claude 4.7 and later models should return a 400 error.